**Organization administration features in the Anthropic Ruby SDK**

Telemetry destinations were added to the Admin API in version 1.79.0 of the Anthropic Ruby SDK (2026-10-14), together with a telemetry destination test endpoint. Version 1.81.0 (2026-10-20) added workspace rate-limit updates to the Admin API, and version 2.6.0 (2026-11-05) added support for signing organization members out everywhere. The list workspaces method gained an `include_default` parameter in 1.77.0 (2026-10-07) and an `ids` filter in 2.5.0 (2026-11-04).